`allowedWorkspaceFolders` and `allowedPluginMcpServers` behaved differently in Setup and the admin console from Claude Desktop v20.10192.0 (2026-12-29), for third-party (3P) deployments. When an administrator removed the last entry from either list, the list then allowed none. Allowing all required picking Not set rather than clearing the entries.